**Code review: nightly cleanup job for Claude message batches**

The job under review tidies up after a product-description pipeline that uses the Message Batches API, the Claude Platform feature for processing many Messages requests asynchronously. For every batch ID recorded that day, it sends this HTTP request:

```http
DELETE /v1/messages/batches/{batch_id}
```

**Comment 1: the job ignores batch status.** The endpoint is correct, and a batch can be deleted with it at any time after processing. A batch can take up to 24 hours, however, so some of the day's batches may still be running. An in-progress batch has to be canceled before it can be deleted. Please poll the status first, then either leave running batches for the next night or cancel them deliberately. Cancellation might not take immediate effect, so check the status again instead of assuming the batch has stopped.

**Comment 2: confirm the download before deleting.** The API holds both the inputs and the outputs on the server until the batch completes and the results are retrieved, because asynchronous processing requires that storage. Until the pipeline downloads the generated descriptions, it has no copy of its own. Make the delete step depend on a successful retrieval.

**Comment 3: the code comment "batches pile up forever otherwise" is wrong.** Batch processing keeps request and response data for up to 29 days after the batch is created. This job removes data sooner than that limit, and the comment should say so.

**Comment 4: the retry window uses the wrong timestamp.** The retrieval retry counts 29 days from `ended_at`. The period runs from `created_at`, and results cannot be downloaded after it has passed.